**A coworker told me the Constant Contact app for Claude only deals with the email's design and has nothing for mailing lists or contacts. True?**

That's mistaken. Besides generating HTML and previews, the Constant Contact app has tools for lists and contacts. Its listing in the Claude marketplace names three:

```
createList
putList
bulkImportContactsJSON
```

Two of them, `createList` and `putList`, are named for lists. The third, `bulkImportContactsJSON`, is named for importing contacts in bulk, with JSON, a text format for structured data, in its name. They are part of the 14 tools on the listing, alongside tools for email campaigns and addresses. The listing shows only the identifiers, so it does not spell out the inputs that each tool accepts.